About 20 minutes, or one pool-recycle, is how long Anthropic's anthropics/oncall-kit expects a fix to take after a CI runner class is put back on its previous image. The kit's fictional runner-infra reference suggests proposing that fix, and routing to the image owner, when a single class runs out of memory following an image update in the window, since the new image has usually raised the memory floor. Continued job deaths afterward clear the image as the cause and send triage back to its first checks, now with the scheduler ruled in. The reference calls this fix an image pin.